The Oracle AI Data Platform Workbench Engineer Agent is a plugin for Claude Code, made by Oracle and listed in the Claude plugin marketplace. It is an agent built from 37 skills. Its job is to operate the full Spark/Delta lakehouse of Oracle AI Data Platform Workbench, a product whose first four words Oracle abbreviates as AIDP, in natural language. A user working in Claude Code describes the work in ordinary words, and the agent carries it out against the lakehouse.